Measuring an experiment with user-generated content (UGC) video ads is the job of one skill in the Claude marketplace plugin UGC Video Ads Skills - Automations.app. Per the listing, it produces a measurement plan that sets out clear metrics, defines conversions, specifies attribution windows and is honest about causal limits. That skill is named `ugc-attribution-testing`.